Every Friday, a music school's software has Claude write progress notes for hundreds of students, which parents receive on Monday. The job reuses the code path of the school's live scheduling chat, so each note is requested immediately, one call at a time, and the notes run long.

Two items in a code-based Claude API cost profile apply. The output check records how long the visible responses are and what `max_tokens` is set to. The latency-tolerance check asks whether a user waits on every response or whether some work can go to batch processing.

For the school, the answers split by job. A parent in the scheduling chat is waiting, whereas nobody waits on the Friday notes, which makes them batch candidates. Batch processing and output-token hygiene are both free wins that lower cost without lowering output quality, though batching adds latency.